`ResourceLink`, marked by `type: "resource_link"`, is a content type in the Model Context Protocol (MCP) schema version 2026-07-28. It refers to a resource that the server is capable of reading and is included in a prompt or tool call result. One caveat applies: resource links returned by tools are not guaranteed to appear in the results of `resources/list` requests.

```json
{
  "type": "resource_link",
  "uri": "file:///project/src/main.rs",
  "name": "main.rs"
}
```